The `.env` file in the chatbot setup guide of the Zoom plugin, a partner-built Claude plugin in anthropics/knowledge-work-plugins, defines six variables. Five hold Zoom credentials and the sixth sets the port to 4000. `ZOOM_BOT_JID` takes the bot's JID, an identifier shaped like an address at xmpp.zoom.us, and `ZOOM_VERIFICATION_TOKEN` takes the webhook secret token.

```bash
# .env
ZOOM_CLIENT_ID=your_client_id_here
ZOOM_CLIENT_SECRET=your_client_secret_here
ZOOM_BOT_JID=v1abc123xyz@xmpp.zoom.us
ZOOM_VERIFICATION_TOKEN=your_webhook_secret_token
ZOOM_ACCOUNT_ID=your_account_id

PORT=4000
```